The `cmaServer` block sits under `egress` in `cma-values.yaml`, the values file for the sandboxes chart of self-hosted Claude Managed Agents on Kubernetes. Its job is to open the path to your servers. It identifies the server pods by namespace (`cma-server`) and by label (`anthropic.com/role: server`), and it gives the port they listen on, 8400.

```yaml
egress:
  cmaServer:
    pods:
      namespace: cma-server
      matchLabels:
        anthropic.com/role: server
    port: 8400
```